**Incident review (example): an unfinished `v1beta1` move meets GKE 1.37.2-gke.1325000**

*System:* self-hosted Claude Managed Agents on Google Kubernetes Engine. A dispatcher gives each session its own sandbox pod through Agent Sandbox resources, which were being moved from API `v1alpha1` to `v1beta1`.

**Impact.** The cluster reached 1.37.2-gke.1325000 mid-move. Sandboxes would neither start nor resume, and the dispatcher logged `failed to convert object version`. That message appears as long as any resource type has `v1alpha1` on record as a stored version.

**Diagnosis.** The on-call engineer listed the API versions:

```bash
kubectl api-versions | grep agents.x-k8s.io
```

Both versions came back, so the stored versions needed fixing. With `v1beta1` alone, the path would have been a sandbox chart reinstall for each environment still on `v1alpha1`, and the move's owner-reference update for the rest.

**Risk check.** Rewriting the record can leave every object of a type unreadable. Google Cloud support must be asked first, unless the move's earlier step had re-stored every object on 1.36.3-gke.1767000 or a later 1.36 version. The team's notes confirmed that it had.

**Fix.** The engineer patched the four CRDs once for the cluster:

```bash
for crd in sandboxes.agents.x-k8s.io sandboxclaims.extensions.agents.x-k8s.io \
  sandboxtemplates.extensions.agents.x-k8s.io sandboxwarmpools.extensions.agents.x-k8s.io; do
  kubectl patch crd "$crd" --subresource=status \
    --type=merge -p '{"status":{"storedVersions":["v1beta1"]}}'
done
```

She reran the version listing until `v1alpha1` disappeared, and then applied the `v1beta1`-only fix to each environment.

**Verification.** One fresh session and one older session each ran a command. A failure would have sent her to `kubectl -n cma logs deployment/cma-dispatcher`. The maintenance exclusion came off only after both sessions worked and neither of the migration's version checks showed `v1alpha1`. No Managed Agents upgrade was in progress. Otherwise, the team would first have finished starting the new release and run its `helm upgrade` for any sandbox chart that had been neither switched nor reinstalled.